**How does my app actually talk to a Claude Managed Agents session? Is it request and response?**

*I'm new to this and expected to send a prompt and get one reply back.*

Claude Managed Agents (in beta) communicates through events. A session and your application exchange them while the agent works, and your side has three jobs. You open a stream to follow what the session is doing. You send events to direct it, for example a `user.message` event that carries a task. And you answer the session whenever it pauses because it needs input from you. Plan your client around that loop: listen on the stream, push events in to steer the work, and respond at the pauses.